Roommates splitting utility bills use a small TypeScript bot, and its maintainer wants to log every piece of Claude's response as it arrives, including turns where Claude asks for a sum. The Claude TypeScript SDK's tool runner, in beta, runs the tools and loops for you. Setting `stream: true` makes it hand out one stream per turn.

```typescript
const client = new Anthropic();
const runner = client.beta.messages.toolRunner({
  model: "claude-opus-5-6",
  max_tokens: 1024,
  messages: [{ role: "user", content: "Gas was 15, water 27. Total?" }],
  tools: [calculateSumTool],
  stream: true
});

for await (const messageStream of runner) {
  for await (const event of messageStream) {
    console.log("event:", event);
  }
}

console.log(await runner);
```

Both levels are written with `for await`: streams outside, events inside. `calculateSumTool` is an addition tool defined with the SDK helpers. The runner can itself be awaited, which is what the closing line logs.